**I'm building a connection-quality indicator for a Zoom Video SDK Windows client. I assume the network status is just good or bad?**

It's finer than that: `ZoomVideoSDKNetworkStatus` has five values. The Zoom Video SDK Windows reference in the partner-built Zoom plugin (anthropics/knowledge-work-plugins) shows this definition:

```cpp
enum ZoomVideoSDKNetworkStatus {
    ZoomVideoSDKNetworkStatus_Good,
    ZoomVideoSDKNetworkStatus_Normal,
    ZoomVideoSDKNetworkStatus_Poor,
    ZoomVideoSDKNetworkStatus_Bad,
    ZoomVideoSDKNetworkStatus_Connecting
};
```

`Good` and `Bad` are both there, with `Normal` and `Poor` listed between them and `Connecting` at the end. An indicator that covers the whole enum therefore needs five cases. Each value begins with the prefix `ZoomVideoSDKNetworkStatus_`.